How many characters are allowed, how text is truncated, and what appears in the empty, loading and error states are questions that a developer handoff is expected to answer under Anthropic's design plugin. Character limits, truncation behavior and those three states are grouped as content specifications. The grouping comes from the `design-handoff` skill in the anthropics/knowledge-work-plugins repository on GitHub.